A developer who needs to look up the configuration fields and method signatures of the Zoom Meeting SDK React Native package can find them inside a Claude plugin. Fields for initialization, for joining a meeting and for starting one are listed next to the package's methods and their return types. That listing is titled "Wrapper API Reference (React Native package)", and it belongs to the partner-built Zoom plugin in the GitHub repository anthropics/knowledge-work-plugins.